The `prompt` field in a Claude Code `--agents` JSON definition holds the agent's system prompt, and it may be empty on Claude Code v2.1.281 or later. An empty value has a specific effect in one case. If the agent has an empty `prompt` and no `memory` field, and you select it as the session's agent with the `--agent` flag, the session's system prompt is left unchanged.